A user profile can show an Anthropic program as `active` while that program does nothing for requests sent through Amazon Bedrock or Claude Models on Google Cloud (Google managed). This happens when the requests come from an AWS account or Google Cloud project that the platform hasn't linked, which leaves Anthropic unable to connect the user profile IDs they carry to the platform's end customer profiles. The missing piece is the cloud account link for the sending account or project.